A code reviewer agent needs to look at files without changing them. With Claude Managed Agents (beta), you get that by starting from nothing and granting only the reading tools: `read`, `glob` and `grep`. This allow-list pattern uses the `agent_toolset_20260401` toolset, with `default_config.enabled` false and one enabled `configs` entry per permitted tool. The Python SDK call looks like this:

```python
reviewer = client.beta.agents.create(
    name="Concurrency reviewer",
    description="Read-only reviewer for concurrency bugs.",
    model="claude-sonnet-5-6",
    system="Review only the files you are pointed at.",
    tools=[{"type": "agent_toolset_20260401", "default_config": {"enabled": False, "permission_policy": {"type": "auto"}},
            "configs": [{"name": n, "enabled": True} for n in ("read", "glob", "grep")]}],
)
```